Moving money, managing it, and investing it are three things that Claude's feature for connected bank and card accounts cannot do. The reason Anthropic gives is that the access is read-only: balances and transactions are read so that questions can be answered. This limit applies to Personal Finance in Claude, as described when its beta was announced on November 5, 2026.